Priya leads a platform team with two requests for Claude Code. When developers see the warning about trusting a plugin, she wants it to mention the team's review channel. She also wants the company's own mods to run ahead of anything a developer installs.

The first request maps to `pluginTrustMessage`, which adds an organization's own text to the plugin trust warning. It is accepted only in managed settings, the settings an organization deploys.

The second maps to `prependPlugins`, which runs the organization's mods before every mod a user installs. Its scope is slightly wider: user settings (`~/.claude/settings.json`) or managed settings.

Neither key goes in a project's `.claude/settings.json` or in `.claude/settings.local.json`, so Priya puts both into the managed settings that her team deploys.